On a food truck's patchy connection, an ordering assistant should notice quickly that it cannot reach Claude at all. Its developer has a single number to tune, and one number cannot treat connecting, sending and receiving differently.

The `timeout` option of the Anthropic Python SDK takes two kinds of value. A float is a number of seconds, so `timeout=20.0` means 20 seconds, compared with the 10-minute default for non-streaming requests. An `httpx2.Timeout` object offers more granular control, with its own values for read, write and connect. The module to import is `httpx2`.

```python
import httpx2
from anthropic import Anthropic

client = Anthropic(
    timeout=httpx2.Timeout(60.0, read=5.0, write=10.0, connect=2.0),
)
```

Here the connect value is the smallest of the three, which matches the assistant's goal. When a request times out, the SDK raises `APITimeoutError`, and such requests are retried twice by default.